**Troubleshooting guide: setup failures in the nextflow-development skill**

The nextflow-development skill, part of the Bio-Research plugin in Anthropic's knowledge-work-plugins repository, runs nf-core pipelines and checks the machine before it does so. Its Step 1 command is:

```bash
python scripts/check_environment.py
```

All critical checks must pass, since a pipeline launched in a failing environment will itself fail. When a check fails, Claude is told to give the user fix instructions and not to continue until everything passes. The skill lists fixes for Docker, Nextflow and Java.

**Docker is not installed.** The user installs it from https://docs.docker.com/get-docker/.

**Docker reports permission denied.** The user runs `sudo usermod -aG docker $USER` and then logs in again.

**The Docker daemon is not running.** The user starts it with `sudo systemctl start docker`.

**Nextflow is not installed.** The install command is:

```bash
curl -s https://get.nextflow.io | bash && mv nextflow ~/bin/
```

**Nextflow is below version 23.04.** Running `nextflow self-update` is the listed remedy.

**Java is missing or below version 11.** The listed remedy is `sudo apt install openjdk-11-jdk`.

**The machine is an HPC system or uses Singularity.** The skill directs these cases to references/troubleshooting.md.

A second checkpoint arrives at Step 3, where a pipeline runs with its test profile on small data. Two commands establish whether that test succeeded, assuming the output directory was `test_output`:

```bash
ls test_output/multiqc/multiqc_report.html
grep "Pipeline completed successfully" .nextflow.log
```

The first confirms that the MultiQC report file exists, and the second searches the Nextflow log for the completion message. When the test run fails, the skill again points to references/troubleshooting.md.